A developer at a freight logistics company keeps a risk register. Last quarter an admin signed off on a security exception in claude.ai, and the register treats that sign-off as permanent. It isn't.

The sign-off is an attestation in Security posture, the claude.ai Organization settings page that compares Claude settings with Anthropic's recommended controls. An attestation is a person's recorded statement about one control, and it stays in effect until one of three things happens:

* Someone clears it or changes it.
* Its end date, `review_date`, arrives.
* The current value changes, if the control is automatic (rated by a check) or information-only (reported, not rated). For an accepted risk on some automatic controls, the check passing also ends it.

The register should store `review_date` and allow for all three endings, since an edit or a setting change can end the attestation before that date.